A loop change is an alteration to how a Claude API agent runs its sequence of calls. Its effect on latency has no fixed direction: the seconds can move either way, leaving the task shorter or longer than before. This is one reason that no latency lever (a change meant to shorten the wait) on the Claude API is treated as free, and why a loop change needs measuring on the workload it is meant to speed up.